During a grant deadline, one office in Angela's agency burned through credit much faster than the three other offices funded from the same pool. Her workaround so far has been to email the office chief and ask people to slow down.

Claude for Government gives tenant administrators like Angela a **spend cap** for this. A spend cap limits how much one organization can spend from its billing account, the pool of dollar credit it is linked to, in a 5-hour window or a 7-day window. She sets a dollar amount for either window, or both, on the Billing page. Once the organization reaches a cap, its usage is refused until that window resets. The cap counts usage on self-managed seat tiers only; usage on Anthropic-managed seat tiers is covered by the seat price and is not counted.